**A pairing session: pointing an Anthropic SDK at a Microsoft Foundry resource**

Priya was helping Tomás configure an Anthropic SDK's Foundry client to call Claude in Microsoft Foundry with an API key.

**Tomás:** The deployment exists. Where are its endpoint and key?

**Priya:** In the new Foundry portal, select **Build**, then **Models**, open the deployment and look at **Details**. **Target URI** is the endpoint URL and **Key** is the API key. With the **New Foundry** toggle off, endpoint details are under **My assets**, in **Models + endpoints**.

**Tomás:** What shape do the endpoints have?

**Priya:** `https://{resource}.services.ai.azure.com/anthropic/v1/*`, with your Foundry resource name as the first part of the host. That holds for API keys and for Microsoft Entra ID tokens alike.

**Tomás:** So the client needs the whole URL?

**Priya:** It needs the key plus one locator. Give it `resource`, and the SDK builds `https://{resource}.services.ai.azure.com/anthropic/` itself. Or give it `base_url` with the full base URL. The two parameters are mutually exclusive, so choose one.

**Tomás:** I would rather keep these out of the code.

**Priya:** The client automatically picks up three environment variables when they are defined:

| Variable | Value |
| --- | --- |
| `ANTHROPIC_FOUNDRY_API_KEY` | Your API key |
| `ANTHROPIC_FOUNDRY_RESOURCE` | Resource name, such as `example-resource` |
| `ANTHROPIC_FOUNDRY_BASE_URL` | Full base URL, such as `https://example-resource.services.ai.azure.com/anthropic/` |

**Tomás:** One of our services is written in C#. Can it use the base URL variable?

**Priya:** No. `ANTHROPIC_FOUNDRY_BASE_URL` is an alternative to the resource name in every SDK except C#, so use the resource name there.